Note is the last column of the options table, the row-per-lever summary from a measured latency search in which many changes to a Claude API workload are weighed on an eval. It records two things about the lever: which route measured it, and what a trade gives up. The numbers themselves (ratio to the baseline, quality and cost per task) sit in the neighboring Result column.